**Time buckets in Get Messages Usage Report**

Each element of the `data` array returned by Get Messages Usage Report (`GET /v1/organizations/usage_report/messages`) is a time bucket with three fields. `starting_at` is the inclusive start, `ending_at` is the exclusive end, and `results` is an array of usage items for that interval. A one-day bucket aligned to UTC midnight has boundaries like these:

```json
"starting_at": "2025-08-01T00:00:00Z",
"ending_at": "2025-08-02T00:00:00Z"
```

The endpoint belongs to the Claude API's legacy Usage and Cost API, and new integrations should use `GET /v1/organizations/analytics/usage`.